After a bad afternoon, a support engineer has to explain why several Claude Code requests hung and then gave up. She needs to know how long people waited, how many tries were made, and whether the server answered at all.

The `claude_code.api_retries_exhausted` event in Claude Code's OpenTelemetry export, logged once when a request fails after more than one attempt, carries those details. `total_attempts` gives the number of attempts, and `total_retry_duration_ms` gives the total wall-clock time across all of them. `error` holds the final error message, `model` names the model used, and `speed` is `"fast"` or `"normal"`. `status_code` is the HTTP status code as a number, but it is absent for non-HTTP errors. Her query should treat a missing `status_code` as its own group, because filtering on that field alone would hide the non-HTTP failures.